# How to authenticate the Claude apps gateway to Microsoft Entra with a certificate

Some identity providers (IdPs) authenticate OAuth clients with a certificate instead of a client secret, as Microsoft Entra does with certificate credentials. The Claude apps gateway supports this through `token_endpoint_auth_method: private_key_jwt`, which requires Claude Code v2.1.284 or later on the gateway server.

**1. Create the key and certificate.** The private key must be RSA, unencrypted, at least 2048 bits, and in PKCS#8 or PKCS#1 PEM form. Any other key stops the gateway from starting. This command produces a suitable key and a self-signed certificate valid for one year:

```bash
openssl req -x509 -newkey rsa:2048 -nodes -keyout idp-client.key -out idp-client.crt -days 365 -subj "/CN=claude-gateway"
```

Copy or mount `idp-client.key` and `idp-client.crt` where the gateway can read them, such as `/etc/gateway/`.

**2. Upload the certificate.** Add the certificate to the gateway's app registration at the IdP. Do not upload the private key.

**3. Edit `gateway.yaml`.**

```yaml
oidc:
  issuer: https://login.microsoftonline.com/<tenant-id>/v2.0
  client_id: <application-id>
  token_endpoint_auth_method: private_key_jwt
  client_assertion:
    private_key_pem: ${file:/etc/gateway/idp-client.key}
    certificate_pem: ${file:/etc/gateway/idp-client.crt}
```

Omit `client_secret`. The gateway refuses to start when a secret is set together with `private_key_jwt`.

**4. Restart and verify.** Look for a boot log line like this one:

```text
[gateway] 2026-10-01T23:07:40.512Z info oidc: client authentication private_key_jwt; certificate CN=claude-gateway, SHA-1 thumbprint DE92821854EE8BAA1D98C758FAA04AABE80B9F57, expires Oct  1 23:07:31 2027 GMT
```

The line gives the certificate's subject, SHA-1 thumbprint and expiry. Check that the thumbprint matches the one the IdP displays for your upload. Then have one developer sign in through the gateway, which confirms that the IdP accepts the certificate.